**Should I answer a `wait` call with `"status": "running"` too, since the job may be ongoing?**

No, a wait call's answer can't be a running result. With async tools in the Claude API, on supporting models, you reply to `wait` using an ordinary `tool_result` in the next `user` message. Any late results, meaning output for earlier async calls, ride along in that message:

```json
{
  "role": "user",
  "content": [
    { "type": "tool_result", "tool_use_id": "toolu_02", "content": "A result arrived." },
    {
      "type": "tool_result",
      "tool_use_id": "toolu_01",
      "content": "227 passed, 1 failed: test_login"
    }
  ]
}
```

Here `toolu_02` is the wait call, and `toolu_01` is the slow call whose final output is being delivered.